# How to match a Claude Code agent proxy exchange to AWS CloudTrail

When the Claude Code agent proxy exchanges a minted identity token for short-lived AWS credentials, the Compliance API records a `ccr_agent_proxy_anthropic_oidc_token_exchanged` activity. These steps connect that activity to your organization's own CloudTrail log.

1. List the activities of that type, and keep paging until `has_more` is `false`:

   ```
   GET /v1/compliance/activities?activity_types[]=ccr_agent_proxy_anthropic_oidc_token_exchanged
   ```

2. Keep the events whose `target` is "aws". Two fields are filled only for that target and are empty for others: `role_arn`, the IAM role the token was exchanged for (for example "arn:aws:iam::123456789012:role/example-role"), and `role_session_name`.

3. Search CloudTrail for the value of `role_session_name`. It is the role session name the temporary credentials were issued under, and it matches the session name that CloudTrail recorded.

4. Identify the Claude side of the exchange. `session_id` names the Claude Code session whose request triggered it, in "cse_01HX..." or "session_01HX..." form, depending on which the session's credential presented. `credential_id` ("apc_01HX...") is the credential row, `profile_id` ("capp_01HX...") is the agent proxy profile it belongs to, and `agent_id` ("cagt_01HX...") is the owning agent. An empty `agent_id` means no agent owns the session.

5. Read `credentials_expire_at` for the date-time at which the cloud credentials expire. If it is unset, the cloud provider returned no lifetime, and the proxy used the credentials for the one triggering request without caching them.

Do not expect one event per request. The feed holds one event per exchange call, and requests served from the proxy's exchanged-credential cache are not recorded under this type. Use the agent proxy network events for per-request detail.